An appliance repair app answers technicians' questions from manufacturer manuals online. A question concerns one chapter of a huge PDF or one row of a parts table, and the team maintains its own trimming scripts to keep costs down.

These are the jobs that dynamic filtering in Claude's web fetch tool suits best. With it, Claude can write and run code that narrows fetched content before it enters the context window. It is particularly useful in four cases: pulling specific sections out of long documents, handling structured data on webpages, picking relevant information out of PDFs, and lowering token costs on large documents.

The team enables it by using `web_fetch_20260209` or later in the Messages API `tools` array, with a Claude 4.6 or later model or Claude Mythos Preview. Azure-hosted Microsoft Foundry deployments lack it.

```json
{"type": "web_fetch_20260318", "name": "web_fetch"}
```